A mobile developer at a small fitness studio wanted members to sign in with their Zoom accounts, and she went looking for code to copy. She opened the PKCE implementation example in the oauth skill of the Zoom plugin, a partner-built Claude plugin for planning, building and debugging Zoom integrations. It sits in the anthropics/knowledge-work-plugins GitHub repository at this path:

```
partner-built/zoom-plugin/skills/oauth/examples/pkce-implementation.md
```

She found no code there, because the example has none of its own. The file is a pointer, and its one sentence reads: "See [../concepts/oauth-flows.md] and official Zoom samples for implementation details."

That leaves her two places to go. The first is `concepts/oauth-flows.md` inside the same oauth skill, reached by going up one folder from `examples` and into `concepts`. The second is the official Zoom sample repositories on GitHub, which the PKCE example file lists by URL.